To address the migration Job, an environment's Job or a credential Secret on a Kubernetes install of self-hosted Claude Managed Agents that began at 0.15.0 or earlier, check the server values file first. If it says `earlierNames: true`, the migration Job is `cma-onprem-migrate` (documented as `cma-server-migrate`) and each environment's Job is `cma-onprem-environment-<name>` (for `cma-server-environment-<name>`). The database password sits in `cma-onprem-db` (for `cma-server-db`) and the inference provider's credential in `cma-onprem-upstream` (for `cma-server-upstream`). The server's Deployment and Service are `cma-onprem` instead of `cma-server`. One Secret differs: `cma-server-keys` corresponds to `cma-onprem-server`.